`workflow_run.*` events each have their own type in the Claude SDK release that adds dynamic workflows to Claude Managed Agents (beta). The same release ships `BetaManagedAgentsMultiagent20261001Params`, the type for the `multiagent_20261001` block that turns workflows on for an agent. That name is identical in Python and TypeScript. Dynamic workflows let an agent write a workflow and start a run in which other agents handle the pieces of a large job. Code that configures the block or handles the events should use these SDK types. In Python, they require SDK version 1.13.0 or later.